**The subagent description warning in Claude Code**

Claude Code's warning about subagent descriptions appears when the combined descriptions of your subagents exceed 15,000 tokens. Built-in subagents are not included in that total. A description is the text Claude uses to decide when to delegate to a subagent, and it takes up context. To fix the problem, trim the `description` fields and move the detail into each subagent's system prompt, which only loads when that subagent runs.